Cause is required to terminate an employee after probation under the Wrongful Discharge from Employment Act, which makes Montana a state where employment is not at-will. At-will here refers to the rule, standard in most of the US, that lets employer or employee end the relationship without cause or notice, apart from statutory exceptions. This description of Montana comes from the offer-letter step of hiring-review, a skill in Anthropic's employment-legal plugin in the claude-for-legal repository.